**Q: I assumed the Archives report in TRES Finance could give me balances for any past date I pick. Is that how it works?**

No. Asset Balances - Archives reads from actual commit snapshots, so a commit must have been completed at or near the date you want. Reconstruction is what you get from the Asset Balances report exported with Time Capsule enabled, which rebuilds balances at a past date without needing a prior commit. The catalog in the `tres-report-advisor` skill of the TRES Finance plugin for Claude Code calls Archives the best choice when you need the exact data that was collected rather than a reconstruction. It lists audit evidence that requires commit-based snapshots and balance trend analysis across all commit dates among the uses.